`check.py` is the verification script of the "Ship Your First Managed Agent" workshop on Claude Managed Agents. It drives the live API and prints PASS or FAIL per part:

```
python check.py --part N
```

The workshop's AGENTS.md notes that learners will not ask for the check, so the coding agent always runs it itself, fixes what fails and runs it again until it passes. Afterwards the agent explains its work in three short bullets: what changed, the Managed Agents concept it uses, and where to see it in the dashboard.